Dispatchers at Elena's company will wait about ten minutes for a route analysis. She has been drafting a paragraph for each agent's prompt that explains the ten-minute allowance.

A latency budget, as built in the Claude Cookbook's Python notebook "Multi-agent teams under latency pressure and budgets", needs no such paragraph. It adds no prompt text at all. The notebook appends a team clock line to the newest user message before each Messages API call, and setting `latency_budget_seconds` gives that line a second number:

```python
result = await run_team(question, latency_budget_seconds=600)
# agents see lines such as: [elapsed 252s / 600s]
```

That second number is everything the lead or any helper is told about the budget. A budget cannot be combined with `latency_pressure=True`; asking for both raises an error. The notebook defaults to `claude-fable-5-1`, and the approach has not been fully tested on Claude Opus 5 and earlier models.